Halfway through grading a batch of flashcards, a language-learning app's script prints "done" and exits, although the agent had just asked to save a card through the app's own function. The script treats any pause as the end of the job.

In Claude Managed Agents, a `session.status_idle` event comes with a `stop_reason` that tells the two cases apart. When `event.stop_reason.type` is `requires_action`, the session is waiting on the client, so the loop has to keep streaming. A loop that handles custom tools, the functions the client runs for the agent, exits on idle only for other stop reasons. The TypeScript SDK version uses a labeled loop:

```typescript
loop: for await (const event of stream) {
  switch (event.type) {
    case "session.status_idle":
      if (event.stop_reason.type !== "requires_action") {
        break loop;
      }
      break;
  }
}
```

Here `stream` comes from `client.beta.sessions.events.stream(session.id)`.